Someone who wanted slides but received another format from Claude can correct it with one message naming the right output. Writing "make this a Claude Slides deck" asks for a deck artifact, and "give me this as a file for PowerPoint" asks for a file instead. A plain request also gets a shared board for planning: typing "Start a whiteboard to plan our product launch" asks for one in Claude Whiteboards, a beta feature of the paid plans (Pro, Max, Ultra, Team and Enterprise).